**Three permission choices, made tool by tool (Claude Managed Agents)**

Approval rules for tools that your application executes are chosen individually in Claude Managed Agents, so one custom tool can differ from the next. There are three choices. Writing nothing gives you `always_allow`; the alternatives are `always_ask` and `auto`. The choice lives inside the custom tool's own definition, as a sibling of `input_schema` and not inside the schema. The field that holds it is `permission_policy`, an object with a `type`:

```json
"permission_policy": { "type": "auto" }
```